Cloud environments are the Anthropic-run option in Claude Managed Agents (beta). For each session, Anthropic supplies a new Linux container on infrastructure it manages, and that container arrives with common languages, databases, and utilities installed. Your part is configuration only: you set the environment's network rules and list any extra packages to install. There are no hosts for you to operate.